**Q: I sign in to Claude Code with my claude.ai subscription, so "Server is temporarily limiting requests" kills the turn on the first hit, right? Only API key users get retries?**

That was the behavior before v2.1.199. On those earlier versions, a session signed in with a claude.ai subscription failed the turn on the first occurrence, and only API key and Enterprise sign-ins retried it.

As of v2.1.199, Claude Code retries this throttle automatically with backoff before showing the error, whichever way you authenticate. If the following message appears on v2.1.199 or later, the automatic retries have already happened:

```text
API Error: Server is temporarily limiting requests (not your usage limit)
```

The throttle is short-lived and unrelated to your plan quota. Wait briefly, try again, and check status.claude.com if it persists.